A real-estate search agent spends many turns calling listing and map tools. At the end, the developer wants one written recap with no further lookups, so the final request omits `tools` altogether. That request can come back with a 400 error.

On Claude API models with preserved thinking, such as Claude Fable 5.1, `tools` comes before all of the conversation's thinking. Removing tools there, other than deferred ones, makes that thinking invalid.

The `tool_choice` parameter turns tools off for a single request while the definitions stay in place. The recap request keeps `tools` exactly as it was on earlier requests and adds this field:

```json
{
  "tool_choice": {"type": "none"}
}
```

Tools are off for that one request, and the thinking from the earlier searches remains valid because `tools` has not changed.